Account managers at a farm-equipment marketplace want a dial that tightens or loosens what a running appraisal agent may spend. The first attempt, placing a limit on an agent that was already working without one, came back as a 400 error.

In Claude Managed Agents (beta, header `managed-agents-2026-04-01`), a session budget, meaning a hard spend ceiling, can be attached only when the session is created. A session that started without one can never receive one. A session that started with one is flexible: its cap can be changed or removed at any time through a session update.

The dial works if every appraisal session is created with a `budget`, for instance a `max_list_cost` of `"1000"` cents ($10). A new cap may be higher or lower but must be strictly greater than the list cost already consumed. An accepted update resumes whatever work the budget had paused.